# Case study: an effort toggle in a Claude Fable 5.1 chat app

A writing assistant on Claude Fable 5.1 offers a "quick answers" switch. Its first version rewrote the top-level `output_config.effort` value from `high` to `low` whenever a user flipped the switch mid-conversation.

That design has two weaknesses. Changing the top-level value between requests can invalidate all or part of the prompt cache. On Claude Fable 5.1, it also steers the model less reliably: the earlier replies were written at the previous level, and the model tends to stay consistent with them.

The preferred approach is per-message effort, a Claude API beta feature. A `system` message sets a new level for later turns while the top-level value stays fixed. Everything before that message is unchanged, so the cached prefix still matches.

The rewrite needs three things:

1. A `role: "system"` message with empty `content` and the new level in `output_config.effort`.
2. The `mid-conversation-output-config-2026-07-01` beta header.
3. The same top-level value as before.

In the Python SDK:

```python
client = anthropic.Anthropic()

response = client.beta.messages.create(
    model="claude-fable-5-1",
    max_tokens=4096,
    output_config={"effort": "high"},
    messages=[
        {"role": "user", "content": "Outline an essay on urban cycling in three points."},
        {"role": "assistant", "content": "1. Infrastructure. 2. Safety. 3. Cost."},
        {"role": "system", "content": [], "output_config": {"effort": "low"}},
        {"role": "user", "content": "Suggest a title."},
    ],
    betas=["mid-conversation-output-config-2026-07-01"],
)
```

The top-level effort is still `high`, and the routine request for a title is answered at `low`.